**Fit assessment: three projects consider the Claude Files API**

The Files API lets an application store a file once and reuse it. In Python, `client.files.upload(file=...)` returns an object with an `id`. Later calls to `client.messages.create(...)` place that ID in `file_id`, inside a content block with source type `"file"`, and no second upload is needed. Three projects weighed it.

**A museum guide that calls Claude through Google Vertex AI.** Not a fit. The Files API is unavailable on Vertex AI, and on Amazon Bedrock as well. On either platform the guide cannot upload its exhibit notes and refer to them by `file_id`.

**A map archive with a 620 MB scanned atlas.** Not as it stands. A single file may be at most 500 MB, so the atlas is over the limit. The archive must also watch the second cap: all of an organization's files together may take up no more than 1 TB.

**A language school that asks repeated questions about one 8 MB grammar PDF.** A good fit, with two notes.

The first concerns cost. Uploading, listing and deleting files carry no charge. File content used in a message is billed as input tokens, so reusing the ID saves uploads while each question that references the PDF is still billed for its content.

The second concerns versions. The school's older scripts send the `files-api-2025-04-14` beta header. The API has left beta and no longer needs it. The current form is `client.files` with no beta header, which works only on Python SDK 0.124.0 or later.